**Domain** and **Token** are the two fields under **Connection** on an MCP tunnel's detail page in the Claude Console (MCP tunnels are in research preview on Claude Platform). **Domain** holds the assigned value, which looks like `abcd1234.tunnel.anthropic.com`, and your proxy's routes are subdomains of it. **Token** is fetched when you click the eye icon, labeled **Show token**. The copy icon then copies the value so you can put it in your tunnel stack's secret store. Treat that token as a secret.